Two staff members at a design agency had their access rejected during a background check. One was asked to sign in again and the other noticed nothing, which puzzled Ines at the help desk. The behavior comes from how Claude Desktop handles a bootstrap server, the HTTPS endpoint that returns each user's configuration. When that server answers `401` or `403`, the app discards its cached token and prompts the user to sign in again. A `401` on a background refresh is gentler, because the running configuration stays in place. What follows depends on the setup. If the same sign-in also serves inference, Claude Desktop treats that `401` as an ended session and asks for a new sign-in. Otherwise it retries at the next check without prompting, which explains the colleague who saw no message.